A separate **Internal use** organization is where team-only traffic goes when a single organization has been serving both your team and people outside your business. For Enterprise Frontier Safeguards (beta, Claude Platform), mark the mixed organization as **Customer use** in the Verification Portal first. The portal can then create the internal organization or link one. Both routes link the two organizations, and that link can't be undone. Finish by moving internal traffic over.